**Q: We concatenate streamed chunks from the Claude API into a release-notes draft. One draft broke off mid-sentence after the stream dropped. Is that expected, or did we misuse something?**

It can happen without any misuse. When a Claude API stream is interrupted, your application may be holding only incomplete content, and handling such partial responses is part of writing a streaming client. Having received some text does not show that you received all of it.

Decide what your code does with an unfinished draft. The stream marks completion with a `message_stop` event, which fires once at the end. In the TypeScript SDK, awaiting `stream.finalMessage()` gives the complete `Anthropic.Message` object and handles completion, error and abort states internally, so it is a better basis for the saved draft than your own concatenated string.